A person who wants a more personalized AI assistant can have an agent work with their own Google Calendar and Notion. Both services are external systems from the agent's point of view, so it needs a way to connect to them. The Model Context Protocol, or MCP, is the open-source standard that can enable this access.